Nothing can be resumed from content that the client failed to keep. When a timeout, network issue or other error breaks a Claude Messages API stream, the first move is therefore to store everything delivered up to that moment. The stored content feeds a new request asking for a continuation, and the missing part of the answer arrives from where the break happened. An unfinished `thinking` or `tool_use` block can't be completed this way, only text. These steps form the capture-and-resume strategy, which excludes streams using strict tools or structured outputs.